A tech lead who approves new third-party packages notices his review queue growing since the team began using AI coding agents. Anthropic's "The enterprise guide to securing coding agents" (November 23, 2026) explains the pattern: agents add both vetted and unvetted dependencies faster than manual processes do. Its example is an agent asked to add JSON schema validation, which will find a package, add the latest version, and have working code in minutes. The guide says that speed can be a risk if agents aren't pointed in the right direction. It flags a second change as well: extensions instruct the agent the moment they connect. The controls it lists as today's practice are pinned versions, review gates, two reviewers on manifest changes, and version-controlled configuration.